**Why repeated create requests keep landing on the fallback model**

An agent using Claude API message threads (beta) may find that each new create request with `fallbacks` is answered by the fallback model, the requested model is never tried, and the API stores none of the turns. The window for this lasts about an hour, but each answered turn starts the hour over. It opens when a create request, or a request sent without `thread`, falls back, and it covers later create requests for that same conversation. This server-side fallback behavior is called sticky routing.